Tomás, a computer science student, is adding in-meeting text messages to his final-year Windows project. He has a blank C++ file open and doesn't know what to put at the top.

Meeting chat in a Zoom Meeting SDK Windows C++ app requires two headers, according to the chat example in the partner-built Zoom plugin for Claude (GitHub repository anthropics/knowledge-work-plugins):

```cpp
#include <meeting_service_interface.h>
#include <meeting_service_components/meeting_chat_interface.h>
```

The second path includes the `meeting_service_components/` folder, so Tomás should copy it exactly. Chat code works with both the meeting service, `IMeetingService`, and the chat controller it returns, `IMeetingChatController`. In the same example, the header file for the chat event listener class, `MeetingChatEventListener.h`, includes `meeting_chat_interface.h` by that path before declaring a class derived from `ZOOMSDK::IMeetingChatCtrlEvent`.